A developer who wants to code with Claude in the terminal, without a separate subscription for it, can do so through Claude Code on the Ultra plan. Someone who wants to be among the first to try new models, features, and products gets that from the same plan, where the benefit is called priority access.